**Comparison: Futures Tools and Options Tools in the CoinDesk Connector for Claude**

The CoinDesk Data & Indices Connector, available in the Claude marketplace, covers two kinds of derivatives, and its listing gives each a separate set of tools. Futures have nine tools and options have six.

| Name ending | Futures tool | Options tool |
|---|---|---|
| instruments | `fetch_futures_instruments` | `fetch_options_instruments` |
| tick | `fetch_futures_tick` | `fetch_options_tick` |
| ohlcv | `fetch_futures_ohlcv` | `fetch_options_ohlcv` |
| oi_tick | `fetch_futures_oi_tick` | `fetch_options_oi_tick` |
| oi_ohlcv | `fetch_futures_oi_ohlcv` | `fetch_options_oi_ohlcv` |
| fr_tick | `fetch_futures_fr_tick` | none listed |
| fr_ohlcv | `fetch_futures_fr_ohlcv` | none listed |
| orderbook | `fetch_futures_orderbook` | `fetch_options_orderbook` |
| trades | `fetch_futures_trades` | none listed |

Each of the six options tools has a futures counterpart with the same ending. The gap of three comes from the two tools containing `fr` and from `fetch_futures_trades`, none of which has an options equivalent in the list.

The abbreviations line up with the data that the marketplace listing promises. According to that listing, the connector reaches regulated indices, benchmarks, spot prices, futures and options data across leading exchanges, including funding rates, open interest, orderbook depth and trade history. The letters `oi` match the initials of open interest, meaning contracts still outstanding, and `fr` matches the initials of funding rate. OHLCV is the usual market abbreviation for open, high, low, close and volume.